**Preparing to roll back an Agent Proxy update on a VM**

Rollback preparation happens before anything changes. Root keeps copies of the systemd unit, its drop-ins, and whatever hooks folder or `EnvironmentFile=` file the unit names, stored where no one but root can read or write. The key file and certificate authority files stay out of those copies. Also note the unit, settings, request hook, and file owners and modes. The last item to record for the self-hosted Agent Proxy is its Claude Code version, printed with the account and path from your unit:

```bash
sudo -u agent-proxy -H /var/lib/agent-proxy/.local/bin/claude --version
```